A security reviewer imagines a contract clause that tells the reader to delete records or run a command, and asks what the reader could actually do. In the contracts skill of Anthropic's Claude for Healthcare plugin, the primary sweep, the main pass that reads the corpus, holds no tools at all. Each document is read by a one-shot extraction session spawned with every tool disabled:

```
--disallowed-tools "*"
```

Such a session can emit findings and nothing else, and a quote that isn't verbatim in the document is refused at insert. Reader agents, which do hold a limited set of tools, run in only two cases: for the rescue pass over documents the sweep could not finish, and on surfaces without a `claude` CLI.